A beekeeping supply cooperative has written its own procedure for grading honey shipments and created it as a reusable guide in its organization. The developer wiring up the agent is about to refer to the guide by its title, the way Anthropic's Excel helper is called `xlsx`.

Names work only for Anthropic's pre-built skills. In Claude Managed Agents, an organization's own skill is a custom skill, created through the Skills API, and it is referenced by the ID which that API holds for it. The entry goes in the agent's `skills` array at `agents.create()`:

```json
{"type": "custom", "skill_id": "skill_abc123", "version": "latest"}
```

Here `type` is `"custom"` and `skill_abc123` stands for the grading skill's real ID. `GET /v1/skills` lists skills. The Skills API is out of beta and needs no beta header, while agent creation uses `managed-agents-2026-04-01`.